**The OneSignal Connector for Claude: An Overview**

OneSignal appears in the Claude marketplace on claude.com as a connector, with an "Add to Claude" button on its page. The listing sums it up in one line: "Agentic access to OneSignal's customer engagement platform for messaging, users, and analytics." The connector is provided as the OneSignal MCP server, which is the piece that gives AI agents direct access to that platform through a set of named tools.

The listing's description of what agents can do falls into three kinds of work.

The first is exploration. According to the listing, an agent connected through the OneSignal MCP server can explore five kinds of material on the platform: users, segments, messages, templates, and analytics.

The second is analysis and support. OneSignal's listing says that agents can answer product questions and campaign questions, troubleshoot delivery and engagement issues, and generate insights.

The third is creation. Agents can help create personalized omnichannel messaging, a term that refers to messaging that spans several channels. The listing names six of them: push, email, SMS, RCS, in-app messaging, and Live Activities. Its wording for this capability is that agents "help create" the messaging.

Taken together, the listing presents the OneSignal MCP server as covering looking through platform data, diagnosing problems with delivery and engagement, and contributing to new messages, all within OneSignal's customer engagement platform.